**I set Review runs on our GitHub organization's row in Claude Code Review, yet only some repositories are getting reviewed. I thought covering the org meant every repo. What happened?**

Check how the Claude GitHub App was installed. Organization-wide coverage reaches only the repositories the app has access to. When the app was installed on selected repositories instead of all of them, Claude reviews that selection and nothing more. The fix is on GitHub: change the app's repository access so it includes the remaining repositories. Also look at the **Repositories** table in **Organization settings > Claude Ship** on claude.ai, because any repository that was turned off on its own row stays off when the organization's row is set.